The comps-analysis skill, in the market-researcher plugin of Anthropic's financial-services GitHub repository, sets metrics by industry. For Software/SaaS, the must-haves are Revenue Growth, Gross Margin and Rule of 40 (Growth % + Margin %). ARR (annual recurring revenue), Net Dollar Retention and CAC (customer acquisition cost) Payback are optional, and Asset Turnover and inventory metrics are skipped. For Manufacturing/Industrials, the must-haves are EBITDA Margin, Asset Turnover and CapEx/Revenue; ROA (return on assets), Inventory Turns and Backlog are optional; Rule of 40 and SaaS metrics are skipped.